For SEO, Google Business Profile (GBP), pay-per-click (PPC), content and AI visibility work on SearchAtlas, the Claude marketplace carries a plugin whose workflows draw on the SearchAtlas MCP (Model Context Protocol). Its listing calls it the official command-line toolkit from SearchAtlas, and the plugin's name is SearchAtlas Toolkit.